An elevator maintenance firm wants a one-paragraph recap of each inspection report. Its Java developer has already built the report as a `DocumentBlockParam` named `doc`, but the familiar `.addUserMessage("...")` call is being used with a string, and the PDF and the instruction have to travel together.

A user message in the Claude Java SDK can be a list of content blocks, each holding one piece such as a document or some text. The builder method is `.addUserMessageOfContentBlockParams(List.of(...))`, and every item is a `ContentBlockParam`. `ContentBlockParam.ofDocument(doc)` wraps the PDF, while `ContentBlockParam.ofText(...)` wraps a `TextBlockParam` carrying the instruction.

```java
MessageCreateParams params = MessageCreateParams.builder()
    .model("claude-opus-5-6")
    .maxTokens(16000L)
    .addUserMessageOfContentBlockParams(List.of(
        ContentBlockParam.ofDocument(doc),
        ContentBlockParam.ofText(TextBlockParam.builder().text("Summarize this").build())))
    .build();
```

For `client.messages()`, these types are imported from `com.anthropic.models.messages`.